Suppose a database lives in a private VPC, needs a credential, and should answer only a fixed, audited set of queries from an agent on Claude Managed Agents. Those needs are met without a standing server when the application runs each query in its own process and returns the result to the session, so the secret stays out of the sandbox. Anthropic recommends this approach for any secret-bearing data source, and it is called the host-side custom tool pattern.